Outbound identity federation is the AWS account setting that lets AWS confirm to Anthropic that the account is yours. Turning it on is the first AWS CLI step when you request access to zero data retention (ZDR) for end customers (your company's customers) on Amazon Bedrock:

```bash
aws iam enable-outbound-web-identity-federation
```

AWS might answer with a `FeatureEnabled` error. That response only means the setting is already on, so you can go on to the access request itself.